**Quick check: in skill-creator's benchmark.json, a run's pass rate, time and tokens live inside a nested object rather than directly on the run?**

Yes. Every run in the `runs[]` array of `benchmark.json`, the Benchmark mode output of Anthropic's skill-creator skill, has a nested object named `result`. The schema's field list gives it `pass_rate`, `passed`, `total`, `time_seconds`, `tokens` and `errors`, and the example in `schemas.md` also shows `failed` and `tool_calls`:

```json
"result": {
  "pass_rate": 0.85,
  "passed": 6,
  "failed": 1,
  "total": 7,
  "time_seconds": 42.5,
  "tokens": 3800,
  "tool_calls": 18,
  "errors": 0
}
```

The nesting matters, because placing `pass_rate` at the top level of a run makes the viewer show empty or zero values.